Arjun, who owns a small print shop, spent an afternoon quizzing Claude about paper stocks and finishing, a subject he knows thoroughly. He now has a page of notes and no clear idea what to do with them.

The next step is a short reflection that turns those notes into decisions, and it works after testing Claude or any AI assistant on a familiar topic. Arjun first identifies which capability showed up most clearly and which limitation appeared. Then he asks himself whether he would have caught that limitation if the topic were one he did not know well. From the answers, he names one task he would feel fine handing to AI right now and one task he would want to keep a closer eye on. Those two tasks give him a starting rule built from his own observations.